**Browser uploads take either `paths` or `document_ids`. How do I decide, and must I pick only one?**

Decide by file access. In Claude's browser use tool (`browser_toolset_20260801`), the optional `file_upload` member uses `paths` for files on the executor's filesystem. They fit when the executor, the process driving the browser, can read your application's files directly, which is also the condition under which you fill in a download's `path`. When it can't, your application stages the files for the browser and Claude refers to them by `document_ids`.

A call can carry both, and at least one is required. Your application defines what the identifiers mean. Scope them the way you scope `paths`, so that they resolve only to files staged for the current task.